When a company settles measurement and retention for Claude Enterprise, the people accountable for data risk need to be at the table. Depending on how the company is arranged, that may mean security, legal or compliance. The Owner comes to them with a set of options, a recommended choice, and an account of how costly each option would be to change. Of the five rollout decisions, this is the one named Visibility.